The maintainers of Claude for Legal (anthropics/claude-for-legal) test each submitted MCP (Model Context Protocol) connector against the plugin workflows before merging it. The outcome decides where it is listed. A connector that passes the retrieval-quality and injection-resistance checks goes into the plugin's default `.mcp.json`. Other connectors are documented in the plugin README, and users add them themselves.